**Why wrap the MCP session in a custom class**

Resources held by a connection to a Model Context Protocol (MCP) server have to be cleaned up properly when the connection is no longer in use. In Python, the object with this requirement is the Client Session from the MCP Python SDK. To have the cleanup happen automatically, a developer can put the session inside a wrapper of their own. The Claude Academy course "Building with the Claude API" follows this approach and calls the wrapper the MCP Client class.